**`permission_error` is not the missing-key error**

`permission_error`, returned with HTTP 403 by Claude Managed Agents (beta) endpoints, means that the API key does not have permission for the operation it tried. It is distinct from `authentication_error`, which arrives with HTTP 401 when the key is invalid or missing. Both involve the API key, but the first is about what the key may do and the second is about the key itself.